**Q: Can someone paste a minimal curl command for listing my organization's API keys on the Claude API?**

This calls the List API Keys endpoint, `GET /v1/organizations/api_keys`, with no filters:

```bash
curl https://api.anthropic.com/v1/organizations/api_keys \
    -H 'anthropic-version: 2026-10-21' \
    -H "Authorization: Bearer $ANTHROPIC_API_KEY"
```

The command sends two headers. `Authorization` carries a bearer token, read here from the `ANTHROPIC_API_KEY` environment variable. `anthropic-version` is set to `2026-10-21`, and for this endpoint that header is an optional string. All of the query parameters are optional as well. Without them, you get a page of up to 20 keys, and Admin API keys are not included, because they are listed only on request.